A hobbyist wiring a C# front end to a native library hits her first type mismatch: the text typed into her form is a .NET string, while the library takes and returns wide C++ characters.

The basic C++/CLI wrapper pattern in the Zoom plugin's UI Integration Guide for Zoom Video SDK Windows, in Anthropic's knowledge-work-plugins repository, converts in both directions. The wrapper includes `<msclr\marshal_cppstd.h>` for string conversion. A managed `String^` becomes a native `std::wstring` through `marshal_as`:

```cpp
std::wstring nativeParam = msclr::interop::marshal_as<std::wstring>(param);
m_pNative->doSomething(nativeParam.c_str());
```

Here `param` is the managed string and `m_pNative` points to the native object. On the way back, a native `const wchar_t*` is turned into a managed string with `gcnew String(result)`, and the method returns `nullptr` when the result is null:

```cpp
const wchar_t* result = m_pNative->getResult();
return result ? gcnew String(result) : nullptr;
```